The DCF command in the financial-analysis plugin of Anthropic's anthropics/financial-services repository has Claude compare the EV/EBITDA multiple implied by the finished discounted cash flow model with the median multiple of the comparable companies. When the two are far apart, the instruction is to find the cause. The command illustrates this with the line "If DCF implies 25x but peers trade at 12x, investigate why".